**Recognizing the ends of a Managed Agents session listing**

A `null` cursor marks an end of the list returned by `GET /v1/sessions` in Claude Managed Agents (beta). With nothing further to fetch, the null field is `next_page`. On the first page, it is `prev_page`. A non-null value in either field is an opaque token, passed back as received, and the direction of travel depends on which one is chosen. Forward and backward requests both place the token in the `page` query parameter, keeping `order` unchanged to avoid a 400 error.